Storage keeps growing on the Model Context Protocol (MCP) server that Henrik operates for a genomics lab. Old background jobs pile up, and he is unsure whether the protocol lets him clear them while a client might still ask about them.

The MCP Tasks Extension (SEP-2663, created 2026-04-27, Final) allows it through the task's time-to-live. A task is the record of a `tools/call` that the server processes asynchronously, and its `ttlMs` field holds the TTL. A server MAY mark a task as `failed` at any point after the TTL elapses, and it MAY then delete the task at any time.

Both steps are optional, and neither has to happen at the moment of expiry, so Henrik can run them as a periodic cleanup. The value of `ttlMs` MAY change during a task's lifetime. SEP-2663 is a historical record, and the current MCP specification is authoritative.